Which skills, MCP servers and commands does a given build of a plugin include? In the Claude Enterprise Plugins API, the plugin version object for that build lists them in its `components` array. An entry such as `{"type": "skill", "name": "account-research", "description": "Researches a customer account before a call."}` shows the three keys that each item carries. Code that prints an inventory should handle a missing description, because `description` may come back as `null`, as it can for an `mcp_server` entry named `crm`.